**The old containers have to be up for the names to be read**

A board-game café's reservation agent is mid-upgrade on Docker Compose. Its developer shut the old stack down early, and the new one lacks the database and volume names that it needs.

Self-hosted Claude Managed Agents provides `keep-names.sh` to record those names in `.env`. The script reads the old containers, so bring them back first. Use a terminal set up as for preparing the new release, and run these in the old Compose directory:

```bash
docker compose up -d
sh "<new-directory>/keep-names.sh" && cp .env "<new-directory>/"
```

Replace `<new-directory>` with the new Compose directory's full path. If the script failed or didn't run the first time, also run `cp compose.config.yaml "<new-directory>/"`.

Copying overwrites files, so redo your edits for the new release in each one. Then start the new release from the old Compose directory, which stops the old stack first.